A reviewer reading the launch code for a warehouse label-printing agent stops at the line that places the job's credential directly in an environment variable named `ANTHROPIC_WORK_SECRET`. The line follows the setup for self-hosted sandboxes, but this team's workers now serve a self-hosted Claude Managed Agents server.

For production workers on such a server, the credential travels by file. The credential is the work item's secret, which the server accepts for one session only. Wherever the self-hosted sandbox setup sets `ANTHROPIC_WORK_SECRET`, the team instead writes the secret to a file and sets `ANTHROPIC_WORK_SECRET_FILE` to that file's path:

```bash
export ANTHROPIC_WORK_SECRET_FILE=/home/worker/work-secret
```

The path here is only an example. The variable holds the location of the file, not the secret itself, and the file must be readable only by the container's user.